A systematic prompt evaluation workflow takes the guesswork out of prompt engineering for Claude. Because each prompt version is run against an eval dataset of sample inputs and scored by a grader, a developer has a measured result for every revision. That result provides confidence that a change to the prompt is an actual improvement and not merely a different variation of the same thing.